The asset-comps writing style guide in Anthropic's anthropics/life-sciences repository closes with common citation mistakes to avoid. They are writing "Studies show..." without citing the studies, writing "Drug X is in Phase 3" without a trial registry link, stating an approval year without linking the FDA announcement or label, citing Wikipedia, discussion boards or unreliable sources, and backfilling citations after writing. The guide tells Claude to add a citation immediately when information is extracted from a source, and it gives this form as a model:

```markdown
[FDA approved the drug in June 2023](url) for adult patients
```